**Can the legal plugin's `/legal-response` put the reply into my email, or am I copying and pasting?**

That depends on whether email is connected via MCP, the protocol used to connect such tools. The `/legal-response` skill in Anthropic's Legal Productivity Plugin has this line for Claude: "If connected to email via MCP, offer to create a draft email with the response". Two details matter in that wording. Claude is told to offer, so the user decides whether the email gets created, and what it offers is a draft. The instruction applies only when the email connection exists. The same skill separately tells Claude to always present the draft response for the user's review before suggesting that it be sent.